`created_at` and `updated_at` are the timestamp fields on member objects from the Claude API's List Compliance Group Members endpoint (`GET /v1/compliance/groups/{group_id}/members`). `created_at` is the membership creation timestamp, and `updated_at` is the membership last-updated timestamp. Each is a date-time string in RFC 3339 format, for example `2025-03-12T18:22:41.123456Z`. Either field can be null instead of a string.